A startup founder building her product on the Model Context Protocol (MCP) keeps a risk list, and one line reads: "What if one of the people at the very top steps down or falls ill while others are still there?"

SEP-2148, the MCP Contributor Ladder (a Specification Enhancement Proposal created 2026-01-15, Final status), covers this under succession of the Lead Maintainer, the role with ultimate authority over MCP. The process starts with the departing Lead Maintainer's written notice. If that person is unable to give notice, it starts when the remaining Lead Maintainer(s) or the Core Maintainers determine that they cannot continue serving. As long as at least one Lead Maintainer remains, those remaining appoint the successor, by majority vote when there are several. They keep governing the project until the appointment is made.